A contract-drafting tool falls back to a second Claude model when its primary is unavailable, and the two get different prompts. The developer hoped to have mismatched reasoning discarded automatically, but the tool's requests don't use `adaptive` thinking.

That rules out the usual setting. Under preserved thinking, the Claude API's prefix check tests whether the conversation before a replayed `thinking` block is unchanged, and per-model `system` or `tools` fail where one model checks another's blocks. Setting `prefix_mismatch_behavior` to `"drop_block"` on that model's requests handles this, yet `"drop_block"` needs `adaptive` thinking.

Without it, the developer merges the two configurations into one shared `system` and one shared `tools` list that both models receive. Since that changes conversations already running, the developer also deletes all earlier thinking in each of them, once.